**Q: Our network blocks `api.anthropic.com`. Does Claude for Government offer another place for Claude Desktop to look for updates?**

Yes. Claude for Government release 2026.10.22.1 added a setting named **Check for updates on releases.claude.com** for networks that block `api.anthropic.com`. You'll find it under Config > Compliance and telemetry. It is off by default, so an admin has to turn it on. It also needs Claude Desktop 1.26832.0 or later, so check which version of the app your members have installed before you count on the setting to cover them.